A crossword-construction agent on Claude Haiku 4.5 reads its model's window size from a config file and pastes the number into the prompt, so that it can pace a long grid-filling job. A teammate asks whether that plumbing is necessary.

It is not. Claude Haiku 4.5 and Claude Sonnet 4.5 have context awareness, meaning they track their remaining context window through a conversation. The Claude API tells them the total by injecting this tag into the system prompt of every request:

```xml
<budget:token_budget>200000</budget:token_budget>
```

There is nothing to enable, and the developer never sends the tag. No other model receives it; giving another model an explicit budget takes task budgets, a beta feature, on a model that supports them. Claude Sonnet 4.5 is retired on Anthropic-operated platforms, while partner-operated platforms set their own retirement schedules.